**Post-incident review (illustrative): a comment nobody could see was deleted**

*Background.* On the Security posture page in claude.ai, an attestation records how an organization stands on a security control. A written answer saved with it is called the comment.

*Sequence of events.*

1. An administrator attested to a control and saved a comment explaining the decision.
2. The organization later moved to a HIPAA-ready Enterprise plan. On that plan the attestation's fields are stored, comments usually cannot be saved, and any comment that was saved is stored.
3. With comment saving blocked, the page stopped displaying a comment box and asked for no answer during attestation. The earlier comment remained stored, but the page hid it.
4. A second administrator tried to attest to the same control again. The page refused the save.
5. Taking the refusal for a fault, the administrator cleared the attestation. That deleted the hidden comment.

*What was misread.* The refusal in step 4 was a safeguard: the page usually refuses a new save for a control with a hidden comment, to protect that comment. The protection is not guaranteed. When a save goes through, the fields are replaced and the earlier comment is kept, replaced, or deleted, so attesting again could also have deleted it.

The empty-looking page in step 3 was misread too. It showed that comments were blocked, which said nothing about whether an older one existed.

*Action item.* Any attestation made before comment-blocking settings applied might carry a hidden comment. If the organization might need that comment, administrators contact the Anthropic account team before clearing the attestation or attesting again.